A project that moves from the Claude API to a cloud provider can still ask Claude for responses that follow a schema. Amazon Bedrock, Amazon Bedrock (bedrock-runtime) and Claude Platform on AWS offer the capability as stable. So do Microsoft Foundry and both forms of Claude Models on Google Cloud, Anthropic managed and Google managed. The capability is named structured outputs.